To survive hiccups in the service that stores the company's encryption key, the developer of a real-time trivia game has started writing one resubmission loop for live questions and another for the weekly bulk generation of question packs. Only the first loop is needed.

With customer-managed encryption keys (CMEK), the key lives in the customer's key management service (KMS). When a request fails because Anthropic can't reach that key, the Messages API returns a 503 error with the code `cmek_key_unreachable`, and the caller can retry the request. The live path therefore watches for that status and code and sends the request again.

The bulk job runs through the Message Batches API, which retries such requests itself until the key is available or the batch expires. A disabled key gives a different Messages API response: a 400 with `cmek_key_disabled`.